**Q: I care more about having something to show people than about planning files. If I work through Skill 9 of scientific-problem-selection, what do I get for presenting the project and for my reading list?**

Skill 9, the meta-framework in the bio-research plugin of Anthropic's knowledge-work-plugins repository, includes both alongside its core documents. Three communication materials cover presenting: `Presentation_3slides.pptx` is a 3-slide deck, `Summary_1page.pdf` is a one-page written summary, and `Elevator_Pitch.txt` holds the elevator pitch. The reading list becomes a reference library named `Key_Papers.pdf`. That file is an annotated bibliography of 30-50 papers, organized under four headings: Ideation, Technical, Impact and Pivots.